**Someone put "log `response.usage`" on our Claude API cost-cutting list. Why is logging on there at all?**

When an application doesn't record usage and the usage and cost reports aren't available, `response.usage` is how every later change gets measured. Adding it is classed as a free-win diff: it doesn't affect output quality, and it opens the measurement channel for the levers that follow. The same data feeds evals. A minimal eval runner stores `response.usage` alongside each output it produces, and that is what lets it report cost per task for a configuration next to the pass rate.